**Why the open file's path goes with the first message after a VS Code reload**

After VS Code starts or reloads, the next message to Claude carries the path of the file that is open, with no click in that file needed. The Claude Code VS Code extension adopted this behavior on December 1, 2026, in version 2.1.334. Anyone who doesn't want the path included can switch it off with the `claudeCode.attachOpenFile` setting.